# Organizing MCP primitives beyond flat lists

Whether and how Model Context Protocol (MCP) primitives might be arranged in something other than flat lists is a matter of exploration for one working group. Two leads, Tapan Chugh and Sam Morrow, run it, and people who want to follow along on Discord use `#progressive-disclosure-wg`. The exploring group is Progressive Disclosure.